**Choosing the layout members see in Claude Desktop (Claude for Government)**

An agency can show members Chat combined with Cowork, the longer-task feature (**Standard**), Chat (**Simple**), Chat without Advanced file analysis (**Chat only**), or Code alone (**Off**). Picking any of these four takes precedence over the individual Chat, file analysis, and Cowork switches, except where a higher level has locked a switch. A fifth value, **Separate settings**, lets those switches decide. The Claude for Government **Config** setting with these values is **Claude Desktop home**. Its default comes from Anthropic, and Claude Desktop versions before 1.52386.0 ignore it.